**Spotting Claude Code sessions that are waiting on a prompt**

A session paused at a sandbox, MCP-input or managed-settings prompt used to appear as "Working" even though it was waiting for a response. Claude Code 2.1.212 relabeled those three cases as "Needs input" on July 17, 2026. The new status was visible in two places: the agent view and the output of `claude agents --json`.